**Decision guide: it works in one place and fails in another (Zoom Contact Center)**

Some common Zoom Contact Center problems share a shape, in which something succeeds in one setting and fails in a neighboring one. The Contact Center reference of the Zoom plugin, a partner-built Claude plugin, gives answer patterns for them. The symptom determines which branch to follow.

**Branch A: the integration uses Smart Embed, one of the Contact Center surfaces.** This branch applies if the hosted environment fails although a local HTML test works, or if the embed never receives the session after the login popup completes.

- Does the allowed domain configuration exactly match the production origin? Verify that it does.
- Are the `origin` usage and the `postMessage` contract assumptions valid? Check both.
- Does the hosted environment impose iframe, sandbox or CSP (Content Security Policy) restrictions? Inspect them.
- Could the surrounding app be interfering? Reproduce the failure on a minimal, embed-only page to isolate the app layer.

**Branch B: API calls fail on authentication.** Take this branch if the same bearer token can call Zoom Phone endpoints while Contact Center endpoints return 401 or invalid token.

- Are the Contact Center scopes present on the active token? Confirm them there, and not only in the app config.
- Does the requester have Contact Center admin permissions in the target account? Confirm this.
- Has an owner or admin been reassigned? Such reassignment can break behavior, so confirm that the account context did not drift.
- Did a scope or a role change? The token should be regenerated after any change of either kind.